A chess-training site lets premium members have a game reviewed by `claude-opus-5-6` in place of the usual model. The developer swapped only the model name for those reviews, assuming the effort level saved on the assistant would still apply.

It does not. In Claude Managed Agents, a `model` override passed through `agent_with_overrides` replaces the agent's `model` object in full for that session, and the agent's `effort` setting lives inside that object. Without its own `effort`, the session runs at the overriding model's default level, here the default for `claude-opus-5-6`. To choose the level, pass `model` as an object (Python SDK):

```python
session = client.beta.sessions.create(
    agent={
        "type": "agent_with_overrides",
        "id": agent.id,
        "model": {"id": "claude-opus-5-6", "effort": review_effort},
    },
    environment_id=environment_id,
)
```

A level that the overriding model doesn't support returns a 400 error, so `review_effort` has to be valid for that model.